A math tutoring app fills a side panel with a running account of Claude's reasoning while a student waits. After the move to Claude Sonnet 5.6, the panel sits empty and then fills all at once.

The panel shows thinking summaries, the condensed text of the model's reasoning. On Claude Sonnet 5.6, each summary arrives only after the reasoning ends, so it no longer works as a live progress display. The developer can show progress some other way during the wait, or replace the summaries with thinking titles, a feature that is in beta.

The quiet stretch has a second consequence. An app that calls Claude Sonnet 5.6 through LiteLLM, or through any client that waits for text, needs to be set up to avoid timeouts while the model thinks.